An intermediary that wants to record where a skill served over the Model Context Protocol (MCP) came from, or that it was verified, has an optional place to do so: the `_meta` field, under a reverse-domain prefix of its own. It stays out of `io.modelcontextprotocol.skills/`, because that prefix is reserved for the extension. No meaning for such provenance or verification annotations is defined by SEP-2640, the MCP Skills Extension that permits them, which was created on 2026-04-23 and is Final.